Proving that requests reach the intended workspace and proving that zero data retention (ZDR) access is on call for different models. For the second question, send a single request via the eligible customers' workspace to a model covered by your terms; that is the access test. For the first, on the Claude API, send a request through every workspace, choosing a model with no data retention requirement while access is still off, and compare the workspace ID against the `anthropic-workspace-id` header in the response; that is the routing test.